# What `metadata_only` records

`metadata_only` is the Anthropic SDK's value for the Metadata only content mode, which Claude API OpenTelemetry tracing uses by default. Under it, a span (one step in a trace) reports identifiers, timing, status, and token counts. It also carries text that you authored, such as the names and descriptions of your agents and tools and the names of your MCP servers. Model prompts and responses are left out; those require the Full content mode.